After adding a plugin in admin settings, Kenji wants proof that it works before he tells his mobile app team to rely on it. The settings show what he configured for @Claude, the agent that responds when tagged in chat, but he needs to know what a running session really received.

Anthropic's claude-tag-troubleshoot plugin, a Claude Code plugin for setting up and debugging @Claude, has a step for this. Its `config-guide` skill recommends that after any configuration change, the admin ask Claude in a new thread to run the `debug-plugins` skill and confirm what actually loaded inside the container. The thread must be new because existing threads keep the configuration they were started with. `debug-plugins` inspects mount directories, the launch command and startup logs to determine which configured plugins and skills loaded, which failed, and why. This command also runs it against the current session:

```
/claude-tag-troubleshoot:debug-plugins
```